**We're rolling agentic coding out to every team. I assumed the tool itself would be the hard part, but a colleague says Fiona Fung's Code with Claude session argues otherwise. Is my colleague right?**

Yes, your colleague has it right. Fiona Fung, Leader for Engineering and Product for Claude Code and Cowork, builds her Code with Claude session "Running an AI-native engineering org" on that premise. The claim applies to a specific transition: the point at which agentic coding stops being one person's tool and becomes the default across the whole organization. At that stage, in the words of the session's description, "the tool isn't the hard part…your processes are." The difficulty lies in how the organization works.